Someone using Claude on their own, on a Free, Pro, Max, or Ultra plan, gets a copy of their data through the individual export process, explained under "Export your Claude data" in the Claude Help Center. The organization data export is a different feature that these plans don't use, since only Team and Enterprise Primary Owners can run it.